`notification_drafted` is a boolean in the claude-for-manufacturing NCR (nonconformance report) contract, required when either `escape_occurred` or `escape_possible` is true. Its companion `notification_deadline` records the contractual clock, often 24–48 hours. The customer notification draft is chained straight off containment, the record of where suspect parts are, so that nobody has to remember to write it separately under time pressure. In the contract's words, "Missing that window is a bigger problem than the defect."